"I keep looking for a way to add the user-data permission to my Console key," writes a developer building a knowledge-sharing tool for a civil engineering firm. The tool should pull project and chat content from Claude's Compliance API, and each read returns 403.

No such option exists. The key starts with `sk-ant-admin01-`, so it is a Console Admin API key, and a key created on the Admin keys page in the Claude Console can't hold `read:compliance_user_data`. Reading chats, files or projects calls for a Compliance Access Key (`sk-ant-api01-...`) created in claude.ai with that scope selected. A standalone Console organization, meaning one with no parent organization, cannot create such a key.

If the tool really needs only the Activity Feed, the Admin API key can be pointed at `GET /v1/compliance/activities`, provided it was created while the Compliance API was enabled.